Connectors let Claude Cowork work directly with the systems a legal team already uses. When setting up triage of non-disclosure agreements (NDAs), add one connector for each tool you want Claude to use. Google Drive and Microsoft 365 are the suggested connections, and DocuSign is marked optional. You control the permissions and access. In a scheduled version of the triage workflow, DocuSign is where cleared NDAs are routed for signature.